**Why do customer-billed requests fail with `enforced_spend_limit_reached`?**

*We aren't even paying for these calls. The customer is, through Linked billing.*

That error points at your organization: it has hit the monthly spend cap of its usage tier. From that moment the Claude API refuses every request from your organization, and requests billed to a customer through Linked billing (the Claude Platform OAuth beta where customers pay via their own Claude organization) are included, because they still run in your organization.

The rule is asymmetric. Usage that you bill to customers adds nothing toward the tier cap, yet reaching the cap blocks that usage along with everything else.